**I want Claude to turn our sales figures into something presentable. Do I have to upload a spreadsheet first?**

A spreadsheet works, but it isn't required. When the goal is presenting numbers, Claude Artifacts can start from a spreadsheet, from a report, or from a live connection. That connection can be to a CRM such as Salesforce or to your data platforms. What you get back is a dashboard or a deck, which Anthropic describes as one "that tells the story." Either result is an artifact, the term for anything Claude makes for you, so it opens beside the conversation and can be edited. Claude Dashboards is in beta on paid plans.